Teams that want their AI agents to take more initiative and to give more personalized help can look at where those agents do their work. Agents gain both qualities when they operate in the same space as the humans on the team rather than behind each person's separate AI use. Claude Academy's "Why multiplayer AI matters" lesson calls this shared-space approach multiplayer AI and credits it with making agents more proactive and personalized.